**What's the curl command to delete a Managed Agents session resource on api.anthropic.com? Do I need to send JSON with `-d`?**

No JSON is needed. The session ID and the resource ID both travel in the URL, and the request below carries no body:

```bash
curl https://api.anthropic.com/v1/sessions/$SESSION_ID/resources/$RESOURCE_ID \
    -X DELETE \
    -H 'anthropic-version: 2026-10-21' \
    -H 'anthropic-beta: managed-agents-2026-04-01' \
    -H "Authorization: Bearer $ANTHROPIC_API_KEY"
```

Set `SESSION_ID`, `RESOURCE_ID` and `ANTHROPIC_API_KEY` in your shell first. This command calls the Claude API's beta Delete Session Resource endpoint, passing your API key as a Bearer token in the `Authorization` header. A 200 response contains `"type": "session_resource_deleted"` along with the deleted resource's ID in `session_resource_id`.